Launch is next week, and Noor, a developer on a merchant assistant, finds that one of the company's systems will not be connected until later. Her instinct is to delete the matching tool for now.

The convention in anthropics/commerce-agents is to leave it. A system that is not wired yet is a backend method that fails; merchant methods raise `ChangeNotApplicable` from `merchant_agent/changes.py`. The tool stays registered, so the prompt bytes do not change. Noor makes the unfinished `MerchantBackend` method raise that exception and replaces it with real code when the system is ready.

A narrower case has its own signal on the shopping side. `NotOffered`, in `shopping_agent/backend.py`, marks one item or seller that the store does not serve while the system itself is on.